**Q: I ran a skill from my customized Claude plugin, noticed it skipped a step, and told Claude to fix the plugin. I figured that made the change permanent. Right?**

Only if you saved afterward. When you run a skill and spot something to adjust, such as a step to add or a format to match more closely, you can tell Claude in the same session: "add this to the plugin so it's right next time." Claude updates the skill, but you must save the plugin again to keep the change.

In general, editing a saved Claude plugin works the same way as customizing it: open a session with the plugin and tell Claude what to change. That means you don't need to cover everything on the first pass.